Claude Opus 5.5 carries two different output limits, depending on the API in use. The synchronous Messages API caps output at 128K tokens. The Message Batches API supports up to 300k output tokens, provided that the request includes the `output-300k-2026-03-24` beta header. The higher limit is a beta capability, and it is tied to batch processing and not to synchronous calls.